A design team at a university core facility generates new binder candidates every few days on a tight schedule. They need a routine for deciding what to keep before the next batch.

For campaigns short of time, the binder-gauntlet skill (anthropics/life-sciences repository) sets two groups of checks at each design round. The shortlist gets B1–B4 (chemical liabilities, charge, hydrophobic surface, aggregation-prone stretches), B7 (designability), B8 (format and manufacturability) and A8 (self-association), which take minutes. The current top N designs also get A1 (re-prediction with a predictor not used in design or scoring, plus pose agreement), A2 (refolding the binder alone) and A5 (the function/epitope test, which superposes the natural partner's complex). Designs are dropped or redesigned on the results, so the checks steer the campaign. This step follows the controls (A3), which come first in the order.